**Memo to finance: why Managed Agents budget figures differ from the invoice**

Engineering now sets budgets on sessions in Claude Managed Agents (beta, header `managed-agents-2026-04-01`). This memo explains what those numbers measure.

A budget is an optional hard ceiling on one session's spend, chosen when the session is created. While the session works, the platform keeps a running price of everything it consumes, and it issues no new model requests once that price reaches the budget. The running price is called the *list cost*, and it adds up three things:

| Item | Rate |
|---|---|
| Model tokens | The list price of each model that was served |
| Web searches | $10 USD per 1,000 searches |
| Session running time | $0.08 USD per hour |

All three use public list rates. Negotiated discounts play no part in the comparison: a session hits its cap when the list-price total gets there, whatever the contract says. An organization with discounts can therefore be billed less than the cap for a session that paused at its budget.

Small differences in reports have a second cause. The `list_cost` values shown on a session and on its events are rounded to the nearest whole cent, while enforcement works from the exact, unrounded amount. Any reported value can sit up to half a cent above or below the figure that the platform acted on.

For sessions launched by a deployment, the deployment accepts the same `budget` and applies it to each session that it starts, so the amount should be read as a per-session figure.